**What's the new RPC for setting the log level in MCP if `logging/setLevel` is gone?**

There isn't one. SEP-2575, the Model Context Protocol proposal created 2025-06-18, removes `logging/setLevel` and provides no replacement RPC. The log level becomes part of each request: the client puts it in the request's `_meta` object under the key `io.modelcontextprotocol/logLevel`. That fits the proposal's stateless model, where every request is self-contained and can be understood in isolation. Since SEP-2575 is a Final document preserved as a historical record, later protocol changes don't appear in it, and the current MCP specification is authoritative.